The new Claude experience combines chat and Claude Cowork, Anthropic's agentic product for multi-step knowledge work. It is rolling out to Pro, Max and Ultra plans. On Team plans (in beta) and Enterprise plans, it is available where the setting "Chat and Cowork unified" is turned on. A user can tell that they have it when the message box no longer shows "Chat" and "Cowork" options. Some steps for using Cowork may look different in that case.